**If my Claude Code skill lists tools under `allowed-tools`, does that replace my permission settings while the skill is running?**

No, it only adds to them for the tools it names. Invoking a skill that defines the `allowed-tools` frontmatter field gives Claude temporary access to those listed tools with no approval prompt on each use. Every other tool still follows the baseline approval behavior in your permission settings, exactly as it did before the skill ran.

One exception matters if you get skills from an MCP server: Claude Code ignores `allowed-tools` in such a skill, so the field grants nothing there.